**Q: With several screen shares possible at once in the Zoom Video SDK, how does the Zoom plugin's raw-data sample keep its subscriptions straight and avoid subscribing twice?**

It keeps a map keyed by share action, the object that stands for a specific share stream, with one frame-receiving delegate per entry:

```cpp
std::map<IZoomVideoSDKShareAction*, ShareRawDataDelegate*> shareDataDelegates_;
```

The Windows example, in the `anthropics/knowledge-work-plugins` repository, applies three rules to this map. If the share action is already a key, it skips subscribing:

```cpp
if (shareDataDelegates_.find(pShareAction) != shareDataDelegates_.end()) {
    return;  // Already subscribed
}
```

When `subscribe` on the share's raw data pipe returns `ZoomVideoSDKErrors_Success`, the new delegate is stored under that share action. When `subscribe` fails, nothing is stored and the delegate is deleted.